Messages API, Beta: that pairing of API and status is what every platform shows for compaction and preserved thinking, the feature that lets thinking blocks stay valid in turns kept after an API-written summary. It holds for the Claude API, Claude Models on Google Cloud (Google managed), Microsoft Foundry in both hosting options, Amazon Bedrock and Claude Platform on AWS. No second API is listed anywhere. The supported models are what vary between platforms.